`FIRST_PROMPT` is the cold-run (first, unresumed) prompt in the Claude Cookbook's scheduled repository reviewer, a Claude Agent SDK recipe in Python. It embeds a unique review id that the agent must echo as `review_id`. It asks for correctness or security problems tied to a specific file and function, each with a summary of one or two sentences and an id of the form F1, F2. It sets the verdict to "concerns" when at least one finding is reported and "ok" when the repository looks clean.

```python
import uuid
FIRST_REVIEW_ID = f"review-{uuid.uuid4().hex[:8]}"
```